At a university, an IT administrator is asked which staff members consumed the most tokens in Claude during the spring term. An organization-wide total would not answer the question, because she needs a figure for each person. Get Per-User Token Usage, part of the beta organization Analytics API on the Claude platform, reports exactly that. She sends a GET request to this path:

```
GET /v1/organizations/analytics/user_usage_report
```

The response covers per-user token usage across a date range, so the term becomes the range and the users become the breakdown. The endpoint is labeled Legacy, which she records beside the call in her script. If the question later turns from tokens to dollars per person, the counterpart is `user_cost_report`, also Legacy.